The MCP Connector is the Claude API option to consider for a remote MCP server that the API can reach. In Go it stands as an alternative to the SDK's `mcp` package, `github.com/anthropics/anthropic-sdk-go/v2/mcp`, where your program opens a session with the server and converts its tools into tools for the beta tool runner. The condition for the connector is that the server is reachable by the API.